**Fixing a certificate error behind a gateway or proxy**

Putting the old root, the renewed root and the issuing CA into the certificate store and then restarting Claude resolves one kind of certificate error in Chat and Cowork on macOS and Linux. It can occur in third-party deployments when the gateway's or proxy's issuing certificate authority names one by serial number. The cause was Claude Desktop v4.23118.0 of 2026-11-05, which stopped honoring cross-certificates between old and renewed private root CAs.